Something caused a spike in Claude spending at a ticket resale site last week. The on-call engineer asks for seven days of hourly figures split by the `squad` label and gets a `400` error.

In the Usage and Cost Analytics API (beta, header `analytics-usage-cost-2026-08-24`), finer time buckets shorten the allowed range when a request groups by project or project tag. With no other dimension, such as `model`, in `group_by[]`, the limits are:

| `time_bucket_width` | Longest range | Project tags in `group_by[]` |
| --- | --- | --- |
| `1d` or not set | 31 days | Up to 5 |
| `1h` | 3 days | Up to 1 |
| `1m` | 6 hours | Up to 1 |

He can find the day with `1d`, narrow it with `1h` over at most 3 days, and finish with `1m` over at most 6 hours. Each request that sets `time_bucket_width` also needs `ending_at`.